**How to accept a Claude artifact invite that went to a different email address**

An artifact invite in Claude is addressed to an email address, and that address is not always the one a person uses for their Claude account. Since the change announced in the Claude changelog on December 10, 2026, a mismatch of this kind no longer prevents the invitee from accepting. The invite can be accepted with the Claude account the person already has.

The procedure has two steps:

1. Sign in to your existing Claude account.
2. Open the artifact invite while you are signed in to that account.

As an example, suppose Priya uses one email address with Claude, and a friend invites her to an artifact at a second address that she does not use with Claude. The friend owns the artifact and is on a Max plan. Priya signs in to her usual Claude account, opens the invite, and can accept it with that account. Under the earlier rule, she would have needed a Claude account with the second address, because accepting required an account that matched the invited address.

Two conditions limit this route. First, it works for invites to artifacts whose owner is on a Pro, Max, or Ultra plan, so the plan named in the condition is the owner's. In the example, that means the friend's Max plan. Second, company domain restrictions still apply, so opening the invite from an existing account does not set them aside.